**Keeping a connector token out of intermediary access logs**

A tunnel's connector token is a credential used to run the tunnel, and it should not show up in the access logs of intermediaries. For that reason, the Claude API operation that reveals it is offered through the POST method. The operation is Reveal Tunnel Token at `/v1/tunnels/{tunnel_id}/reveal_token`, an endpoint of the Tunnels API. Calls must carry `anthropic-beta: mcp-tunnels-2026-06-22`, since this API is a research preview that can change with no deprecation period.